No request is pending and no `wait` call needs an answer: Claude has finished its turn, yet a build is still going. The application's next move is to hold until a running call produces a result and then send a `user` message containing it. Claude's response might call tools or might end the turn again. Although the message has the user's role, the person didn't write it, and an approval check for risky calls must not treat it as consent. This is how late results resume a conversation with async tools on the Claude Messages API.